Product feed problems and Shopping ads problems can be found and fixed from inside Claude, with Windsor.ai as the route to the accounts involved. The Claude marketplace lists a plugin for this job, and its description opens with the words "Find and fix product feed and Shopping ads problems from Claude through Windsor.ai". The plugin is called Windsor.ai for Shopping Feeds.